**Q: We already push Claude Code managed settings, and now I've added MCP restrictions in the Claude Desktop configuration. When both exist, which one applies?**

Claude Code managed settings usually win unless `parentSettingsBehavior: merge` is set. In Claude Desktop on 3P (third-party deployments), that precedence holds for these managed-configuration keys:

- `allowedPluginMcpServers` (since 2.2553.0) lists the remote MCP servers that user-installed and marketplace plugins can connect.
- `deniedPluginMcpServers` (since 2.16120.0) lists the remote MCP servers that plugins cannot connect.
- `strictPluginOnlyCustomization` (since 19.56994.0) stops MCP servers from users' and repositories' Claude Code files when it is `["mcp"]`.

If one of these keys seems to have no effect, check whether Claude Code managed settings are in place without `parentSettingsBehavior: merge`.